An unfamiliar fintech merchant console and a real ticket, rather than a to-do app, make up the practice material for one of Anthropic's virtual Claude Code sessions. Attendees are not left alone with that code, since Claude Code experts are on the call to take questions and get people unblocked. The session is the free 90-minute workshop "Claude Code, Level 1: From Ticket to Pull Request".